**Anthropic Java SDK 2.74.0 and 2.75.0**

Versions 2.74.0 and 2.75.0 of the Anthropic Java SDK were both released on 2026-10-20. Version 2.74.0 made User Profiles generally available, added workspace rate-limit updates to the Admin API, and added two fields to analytics report pages: `data_refreshed_at` and `has_more`. Version 2.75.0 followed with organization webhook endpoints and user profile enforcement events.